**I figured the bull case in these models is basically the best outcome imaginable. Is that how the initiating-coverage skill frames it?**

No. The initiating-coverage skill, in the equity-research plugin of Anthropic's anthropics/financial-services repository, tells Claude that the bull case rationale should describe "optimistic but achievable assumptions." Step 8 of Task 2 (Financial Modeling) asks for a documented rationale for all three cases on the Scenarios tab. The base case describes the most likely scenario. The bear case describes downside risks and triggers. These written explanations accompany the tab's assumptions table and output table, which hold the figures for Bull, Base and Bear.